"It could do everything five minutes ago," reports a tester of a sprint-planning assistant. The developer had just connected Linear by sending a `tools` list with one item, and the agent's other tools disappeared.

Session updates in Claude Managed Agents (beta) use full replacement for `tools` and `mcp_servers`: the array provided becomes the new value, nothing is merged, and an omitted entry is lost. The single-item list dropped the agent toolset. The corrected array names both entries:

```json
"tools": [
  {"type": "agent_toolset_20260401"},
  {"type": "mcp_toolset", "mcp_server_name": "linear"}
]
```

For any addition or edit, the reliable sequence is to `GET` the session, modify the array that it returns, and `POST` the result back. The same care applies to `mcp_servers`, where a list containing only a new server removes the others. The session must be `idle`, with no open workflow run, for the update to be accepted.